At a theatre company, an agent computes rehearsal schedules with local scripts, then writes them to the cast calendar through an MCP server. The developer assumes the sandbox needs internet access for the calendar and for Claude itself, and prepares to open it up.

Neither connection starts in the sandbox. In self-hosted Claude Managed Agents on Kubernetes, your server makes the model calls and connects to MCP servers, so both work in every `egress.mode`: `closed`, `gateway` and `publicInternet`. The setting in `cma-values.yaml` limits only the sandbox's own traffic, such as the shell commands that the agent runs.

Because the scheduling scripts need no network, `closed` fits, and the calendar updates still go through. The same design carries a caveat. Closing the sandbox doesn't close those server-side channels, and an agent can still send data through model calls and MCP servers.